**Which kinds of things can Claude create in my Faraday account? Exact tool names would help.**

The Faraday connector in the Claude marketplace lists these create tools, which are write tools and therefore change your Faraday account:

```
create_account
create_attribute
create_cohort
create_connection
create_dataset
create_market_opportunity_analysis
create_outcome
create_persona_set
create_place
create_recommender
create_scope
create_stream
create_target
create_trait
create_upload
create_use_case
create_webhook_endpoint
```

Many of the names match Faraday's core objects. Connections, Datasets, Traits and Streams belong to data ingestion, and Cohorts define populations. Outcomes (propensity models), Persona Sets and Recommenders model behavior, while Scopes and Targets deliver per-person fields and predictions to destinations.